For the past month, only the pastry team at a bakery wholesaler has been piloting the company's recipe-scaling add-on. Now the developer wants to open it to everyone and clear out the pilot rule. In a Claude Enterprise organization, the Plugins API handles this with installation settings, which control who can use an organization-owned plugin.

The developer first reads what is in place with `GET /v1/organizations/plugins/{plugin_id}/installation_settings`. Next comes `POST /v1/organizations/plugins/{plugin_id}/installation_settings/{target}`, where the target is either the whole organization or one group; here it is the whole organization. Finally, `DELETE /v1/organizations/plugins/{plugin_id}/installation_settings/{target}` with the pastry group as the target removes the pilot setting. The same `DELETE` can remove an organization-wide setting too.

An Enterprise Admin API key is required. The read accepts the `read:plugins` scope, and the two changes accept `write:plugins`.